Legal-contract summaries at a small SaaS vendor involve very long inputs and short replies. The developer has added a home-made counter that pauses the job once too much text has gone out in a minute, and it drifts whenever two workers run at once.

Claude Platform can enforce this on its side with a workspace rate limit. A workspace separates one project's API usage from the rest of the organization, and its rate limit can target requests per minute, input tokens per minute, or output tokens per minute. Long contracts make input tokens per minute the natural choice here.

The setting sits beside a model in the Claude Console:

1. Open Rate limits at `platform.claude.com/spending/rate-limits`.
2. Choose the workspace from the **Workspace** dropdown menu.
3. Click **Edit** next to the model that the job calls.

A workspace value can stay below the organization's limit but cannot raise it.